Seven tools make up the listed toolset for reading MYOB Business figures from a Claude conversation. Their names are `myob_get_profit_loss`, `myob_get_sales_invoice_totals`, `myob_get_outstanding_customer_balances`, `myob_get_outstanding_payables`, `myob_get_standard_payment_terms`, `myob_get_financial_year_dates` and `myob_get_business_info`. They belong to the MYOB plugin in the Claude marketplace, whose listing describes read-only access and notes that the feature is currently in beta.